**Can one managed agent session see two codebases?**

Yes. Work that touches both a client app and the server behind it fits in a single beta Claude Managed Agents session, because a session accepts multiple GitHub repositories.

| Repository URL | Mount path |
|---|---|
| `https://github.com/org/frontend` | `/workspace/frontend` |
| `https://github.com/org/backend` | `/workspace/backend` |

The authorization token is likewise given per repository. In the Anthropic Java SDK, each row of the table becomes one `BetaManagedAgentsGitHubRepositoryResourceParams`; the backend row is built like this:

```java
BetaManagedAgentsGitHubRepositoryResourceParams.builder()
    .url("https://github.com/org/backend")
    .mountPath("/workspace/backend")
    .authorizationToken("ghp_your_github_token")
    .build()
```